Before recommending any research tool to students, a law school librarian asks two questions: how large is the collection, and where does the material come from? For Lawstronaut, a legal data plugin in the Claude marketplace, the listing answers both in its headline: "52+ million verified legal records, sourced directly from official authorities." On size, the claim is 52+ million records. On origin, the claim is that the records are verified and come directly from official authorities. The plugin brings these records to Claude through the Lawstronaut MCP, a Model Context Protocol server. When the librarian writes her recommendation, she can quote the figure and attribute it to Lawstronaut's Claude marketplace listing, since that is where the number and the word "verified" are stated.